**Q: I put "RSA" in our architecture notes for the CA that the Claude Enterprise MCP tunnel creates during setup. That was a guess. Was it right?**

Change it to ECDSA P-384. In release 3.0.0 of the MCP tunnel stack, released December 15, 2026, a certificate authority (CA) created by the setup component used ECDSA P-384.

Two details are worth adding to your notes. The algorithm describes a CA that the setup component itself created, and it is stated for release 3.0.0, so record the release number next to it. The setup component ran from the proxy image in that release, `tunnel-gateway` `v1.0.0`. To confirm that you are on 3.0.0, run `helm list -n mcp-tunnel` for an install made with `helm`, or check the image digests in the deployment directory's `.env` file on Docker Compose.